### Does the advisor spend my session's money?

*I had assumed everything in a Managed Agents session is billed against the cap at the main agent's rate, and that advisor consultations sit outside it. Right?*

Both assumptions are off. In a budgeted multiagent session on Claude Managed Agents (beta), each thread's consumption is priced at the model that actually served that thread, using public list rates. Threads on different models therefore draw down the budget at their own models' prices.

The advisor, set in the agent's multiagent configuration, is inside the cap too. Its consultations are priced at the advisor model's rates and counted against the same budget. All of these costs go toward the one budget that the session's threads share, since there are no per-thread caps.